A homework-help app gives each student project a fixed spending allowance. Its developer wrote a watchdog that checks the Claude Managed Agents session's usage every few seconds and sends `user.interrupt` once the cost passes the limit. Between two checks, the agent can start more model requests.

A session budget is the right way to enforce the limit. The platform's gate runs before each model request: it checks whether consumed list cost has reached the cap and pauses the thread if it has. A session created with a budget goes idle with `stop_reason: budget_reached` and is not terminated.

The developer can create sessions with a budget and retire the watchdog. The budget's amount is in cents, so "500" is $5. To let a paused project continue, update the budget to a value above the consumed list cost, or remove it with `"budget": null`; an accepted update resumes the work automatically.